**I'm writing a cleanup job that deletes finished sessions on self-hosted Claude Managed Agents. What surprises should I plan for?**

A delete through the API removes the session and its history from your database, with these limits:

* The server can refuse the delete while the session is running, so your job has to handle a refusal.
* The server keeps the session's ID.
* Copies elsewhere are untouched. Examples are database backups, exported logs and traces, and whatever the agent wrote to a memory store.
* On Kubernetes, the session's `/workspace` volume can stay after the delete.

Anything in those other locations needs its own cleanup step if you want it removed too.